# How to respond to a customer-owned storage webhook event (Claude API, beta)

Organization webhooks, a beta feature of the Claude API, can notify you about buckets that you use as customer-owned storage. The Admin API calls such a bucket External Storage. Anthropic checks covered buckets daily and sends `external_storage.failed` when one fails and `external_storage.recovered` when it passes again. Both events start with the same procedure.

**1. Acknowledge the delivery.** Return a `2xx` status before doing anything slow.

**2. Fetch the bucket.** Take the ID from the event's `data.id`, which starts with `estrg_`, and authenticate with an Admin API key or an `org:admin` token:

```http
GET /v1/organizations/external_storage/estrg_01SDCCSbTxrXDpWc1phhtcfK
anthropic-beta: efs-2026-10-01
```

**3. If `status.healthy` is `false`, escalate first.** Contact your Anthropic account team immediately, because Sealed Safety Data that never reaches the bucket might be lost. One report covers one failure. Next, repair the bucket, and fetch it again about a day after the time in `status.last_checked_at`. When the value is still `false`, go back to the repair and recheck, without filing a second report.

**4. Find the affected workspaces.** The event doesn't name them. List your workspaces with `include_default=true`, again sending `anthropic-beta: efs-2026-10-01`, and search the `external_storage_id` fields under `inference_data_privacy` for the bucket's ID.

**5. If `status.healthy` is `true` after a failure, report that as well.** Once your account team hears that the bucket works, they can confirm whether Anthropic has to recover data from the period when it was failing.